**Q: Running Claude Code over ssh inside tmux. Is the PR badge in the footer clickable there, and can I disable that?**

Yes on both counts. Claude Code 2.1.217 (July 21, 2026) made the footer's PR (pull request) badge links clickable hyperlinks even when Claude Code can't detect whether the terminal supports them, as happens over ssh or in tmux. If you don't want this behavior, opt out by setting `FORCE_HYPERLINK` to 0:

```
FORCE_HYPERLINK=0
```

You can confirm that your install includes the change with `claude --version`.